# Worked example: a Claude Max subscriber with two billing questions

Dana pays for a monthly Claude Max plan that she bought on the web. Reviewing her latest invoice, she wants to settle two things: how to be billed in another currency, and where to see the API credits that come with her plan.

**The currency.** Dana is one of the subscribers whose plan is charged in a currency other than what newcomers in her region are offered. She first considers asking for the invoice to be corrected, but Anthropic can't change an invoice once it has been issued. The route that works has three parts in a fixed order. She marks her Max plan to cancel at the end of the current term, she waits until that term is over, and only then does she buy a plan again. At that point she can purchase Pro, Max, or Ultra. Whichever she picks is priced in the currency, or offered with the currency options, available to new subscribers in her region. Her web purchase matters here: had she subscribed through Claude for iOS or Claude for Android, the Apple App Store or Google Play would be billing her directly.

**The API credits.** Max is one of three plan types that have monthly API credits, along with Ultra and Team. To see hers, Dana goes to the Claude Console, opens the Console organization linked to her plan, and selects Settings > Billing. Every credit is listed on that page. For her Max invoices she uses a different page with the same name, Settings > Billing in her Claude account, where the Invoices section has a "View" link beside each one.